**Helping with a witness statement without authoring it**

Getting a witness's evidence into a statement is different from writing that evidence, and a lawyer preparing an England & Wales trial witness statement under PD 57AC can get help with the first. Available assistance includes prompts that draw out genuine recollection, organized capture of the witness's own words, a list of the documents shown to the witness, a PD 57AC compliance check of the witness's own draft, and a draft of the solicitor's certificate of compliance. Those five tasks are what Anthropic's litigation-legal deposition-prep skill has Claude offer.